Tracing a remote session back to a Cowork scheduled task is only partly possible in the Claude Enterprise Compliance API. Sessions carry neither the task's name nor its schedule, and `GET /v1/compliance/apps/sessions/remote` cannot filter by task. What a session can carry is a `trig_`-prefixed ID for the task whose run started it, which may point to a task that is gone. Continuing runs do not alter that ID, and a `null` means only that no task was recorded, not that none started or ran there. The field is `scheduled_task_id`.